The `bar-prep-questions` skill in the law-student plugin of Anthropic's claude-for-legal repository is invoked as `/law-student:bar-prep-questions`. Its argument is either a subject or one of three options, as the skill's argument hint shows:

```
argument-hint: "[subject, or --mbe / --essay / --session <n>]"
```

The `--mbe` and `--essay` options match the two kinds of question the skill writes. With `--session <n>`, it runs a focused session of N questions and records the results in `study-plan.yaml`, under the key `session_history`.